**I've seen both `compact-2026-01-12` and `compact_20260112` in Claude compaction examples. Is one of them a typo?**

Neither is. Server-side compaction, where the Claude API summarizes a conversation itself, uses both strings in different places. The hyphenated `compact-2026-01-12` names the beta and belongs in `betas`. The underscored `compact_20260112` is the edit type and belongs inside `context_management.edits`. In the TypeScript tool runner they appear together:

```typescript
const runner = client.beta.messages.toolRunner({
  // ...
  betas: ["compact-2026-01-12"],
  context_management: {
    edits: [{ type: "compact_20260112", trigger: { type: "input_tokens", value: 100_000 } }]
  }
});
```

The edit's trigger has the type `input_tokens`, and its `value` must be no less than 50,000. Beyond the trigger, compaction has other options, including `pause_after_compaction` and custom `instructions`.